**Q: I'm writing my own session storage adapter for the Claude Agent SDK in Python. How do I check that it behaves correctly, and how do I read sessions back out of it?**

Both needs were covered in version 0.1.64 of the Claude Agent SDK for Python. To check an adapter that implements the `SessionStore` protocol, the SDK's interface for session storage, that release added a conformance test harness with 13 contracts, aimed at third-party adapter authors. It lives at `claude_agent_sdk.testing.run_session_store_conformance`.

For working with stored sessions, the same version added 9 store-backed helper functions, all of them async. Among them were `list_sessions_from_store` for listing sessions, `get_session_messages_from_store` for fetching a session's messages, and `fork_session_via_store` for forking a session through the store.